**Cheat sheet please: Claude Enterprise member routes in the Admin API, plus the key scope for each.**

Every member route sits under `/v1/organizations/users` and takes an Enterprise Admin API key. A scope is a permission selected on that key.

| Request | Purpose | Scope |
| --- | --- | --- |
| `GET /v1/organizations/users` | List members | `read:members` |
| `GET /v1/organizations/users/{user_id}` | Fetch one member | `read:members` |
| `POST /v1/organizations/users/{user_id}` | Change a role | `write:members` |
| `DELETE /v1/organizations/users/{user_id}` | Remove a member | `write:members` |
| `POST /v1/organizations/users/{user_id}/sign_out` | Sign out everywhere (beta) | `write:members` |

One request needs a second scope: setting the role to `managed` requires `write:rbac_groups` alongside `write:members`, since a managed member's permissions come from the custom roles attached to their groups. A key with the read-only `read:org_audit` scope can also call both `GET` routes.